**Several tunnel hosts, and a repair that calls for setup**

Picture a Claude Enterprise MCP tunnel running under Docker Compose on a first host and two added hosts. An operator logged in to one of the added hosts is told that setup must run again. That operator should move to the first host before typing anything, because a run on an added host can overwrite its certificate and put another certificate authority (CA) on the tunnel. The rule behind this is that setup runs only on the first host.